**"Be specific and actionable" in skill instructions**

"Be specific and actionable" is one of the best practices for skill instructions in Anthropic's "The Complete Guide to Building Skills for Claude". The guide illustrates it with a contrast. The bad version reads only "Validate the data before proceeding." The good version supplies an exact sample command and lists common failures together with their fixes:

```markdown
Run `python scripts/validate.py --input {filename}` to check data format.
If validation fails, common issues include:
- Missing required fields (add them to the CSV)
- Invalid date formats (use YYYY-MM-DD)
```